State setters on the Claude API's beta tool runner have a side effect in C#, Java and PHP. The runner normally appends the assistant message and tool results after a tool-call turn, and calling a setter inside the loop makes it skip that append for the current turn.

| SDK | Setters |
|---|---|
| C# | `SetParams()`, `PushMessages()` |
| Java | `setNextParams()` |
| PHP | `setMessagesParams()`, `pushMessages()` |

After such a call, the developer's code is responsible for keeping the conversation valid.